Picture a Claude Platform team preparing to have certain stored data encrypted with a key of its own. The person doing the setup has to be an Organization Admin. Any of three services may hold the key: Azure Key Vault, AWS KMS, or Google Cloud KMS. The team also accepts that a workspace with a key must retain data. These are the Claude Platform terms for customer-managed encryption keys (CMEK).